**Ruby: getting the refusal back after the last fallback errors**

A Ruby caller whose non-streaming Claude request was refused can end up holding a refusal even though fallback models were tried. That happens when the last fallback entry fails; errors on earlier entries just advance the list. State for these retries goes in through `request_options`:

```ruby
state = Anthropic::BetaFallbackState.new
options = {request_options: {fallback_state: state}}
```

The beta class that performs them is `Anthropic::BetaRefusalFallbackMiddleware`.